# Do and don't: issuing keys for the Claude Compliance API

Two credentials are in play: Compliance Access Keys (`sk-ant-api01-...`), used by Claude Enterprise organizations, and Console Admin API keys (`sk-ant-admin01-...`), created by organization admins in the Claude Console.

**Do** confirm that the Compliance API is on before making a Console Admin API key for the Activity Feed.
**Don't** reuse one that was created while the API was off. It has no `read:compliance_activities` scope, and later enablement does not add it.

**Do** plan scopes before creation.
**Don't** expect to edit them. Neither key type gains Compliance API scopes afterward. For a Compliance Access Key, the route to different permissions is a new key with the wanted scopes, followed by deletion of the old key.

**Do** give a read-only eDiscovery tool `read:compliance_user_data` and leave out the delete scope.
**Don't** treat a read-only key as low risk. It can retrieve every chat, file, project, and session transcript in each organization it covers, including material that the primary owner has never seen.

**Do** split a workflow that reads and deletes across two Compliance Access Keys.
**Don't** put `delete:compliance_user_data` on the reading key. That scope permanently removes user chats, files, projects, and code artifacts, and separating it means a leaked read key cannot delete data.

**Do** count the Admin API when judging `read:compliance_org_data`.
**Don't** assume it stops at metadata. Through the Admin API it reads plugins and plugin marketplaces, members' personal plugins and their files among them, and (in beta) connectors and members' connector requests. User IDs appear in these reads, and some of them carry names and email addresses.